An agent working in Claude Code can obtain artifacts that have been scanned, verified and governed under its organization's security and compliance policies by consuming them through Artifactory, where those checks take place. The piece that lets Claude Code agents use this path is the JFrog plugin, the official plugin that JFrog publishes in the Claude plugin marketplace.